A freight company's dispatch agent needs to query a routing service that is reachable only inside the company network. The engineer's first plan was a separate relay program with its own network rules and its own copy of the credentials.

The agent already runs on Claude Managed Agents (beta) with a self-hosted sandbox, so the sandbox's worker can do the job. A custom tool is a tool run by the developer's own code: the agent emits `agent.custom_tool_use`, and that code replies with `user.custom_tool_result`. The worker can be that code. Since the worker runs inside the sandbox, the routing tool reaches the internal services, credentials and network egress configured for that sandbox, and nothing beyond them. The engineer therefore makes sure the sandbox configuration allows access to the routing service, declares the tool on the agent, and registers its implementation with the SDK worker.